Two developers at a logistics startup are reviewing their Model Context Protocol (MCP) server's responses about packaged workflows. One left out the caching details as optional extras. The other assumes that a cached answer that is still fresh proves the files are unaltered.

Both are mistaken under the MCP Skills extension (`io.modelcontextprotocol/skills`). Results of `skills/list`, which discovers skills, and of `skills/get`, which retrieves one entry by URI, MUST include `resultType: "complete"`, `ttlMs` and `cacheScope`. An example using protocol revision `2026-07-28` or later, here with an empty listing:

```json
{
  "jsonrpc": "2.0",
  "id": 1,
  "result": {
    "resultType": "complete",
    "skills": [],
    "ttlMs": 300000,
    "cacheScope": "public"
  }
}
```

The first developer needs to add all three fields to both methods' results. The second should read `ttlMs` and `cacheScope` as describing freshness and sharing only, since the cache fields do not provide content integrity.